To halt every background subagent running in a Claude Code session at once, press `Ctrl+X Ctrl+K` and then repeat it within 3 seconds to confirm. An open permission prompt from one of those background subagents does not block the key sequence. Expect one side effect that outlasts the stop itself: the same action switches off artifact auto-replies for the remainder of the session.